An Android integration of the Zoom Meeting SDK can follow a five-step sequence. Work begins with initializing and authenticating the SDK, and the second goal is a first successful join using the default UI. Feature flags/settings and error handling come third. The fourth step is a move to custom UI, taken only where UX control is required, and the fifth adds observability covering meeting status and SDK callback failures. This order is the practical guidance of the Meeting SDK Android Guide in the partner-built Zoom plugin for Claude (repository anthropics/knowledge-work-plugins).